**Since workload authorization grants mean I store no secrets, does that make them zero data retention too?**

No. Workload authorization grants, the by-request Claude API beta that lets an agent call an OAuth-protected MCP server under its own identity, are part of Claude Managed Agents, and they aren't eligible for zero data retention (ZDR). The one exception is self-hosted Managed Agents under Legacy ZDR.

Having no token to create, store, or rotate concerns how the agent authenticates, which is a separate matter from data retention. Managed Agents sessions are stateful resources, and their transcripts persist until you delete them.